**Troubleshooting: a vault lookup on Google Cloud (Anthropic managed) does not return the vault**

*Situation.* You are calling the Claude API's beta Retrieve a Vault endpoint, `GET /v1/vaults/{vault_id}`, through Google Cloud (Anthropic managed), and you are not getting the record you expected. The endpoint fetches one Claude Managed Agents vault, a credential store for agent sessions, by its ID.

*Known-good request.* Compare your command with this one:

```bash
curl https://claude.googleapis.com/v1/projects/$ANTHROPIC_GOOGLE_CLOUD_PROJECT/locations/global/workspaces/$ANTHROPIC_GOOGLE_CLOUD_WORKSPACE_ID/invoke/v1/vaults/$VAULT_ID \
    -H 'anthropic-version: 2026-10-21' \
    -H 'anthropic-beta: managed-agents-2026-04-01' \
    -H "Authorization: Bearer $(gcloud auth application-default print-access-token)"
```

*Checks, in order.*

1. **Host.** It should be `claude.googleapis.com`.
2. **Path prefix.** On this platform the project and the workspace ID are segments of the URL. The order is `projects`, then `locations/global`, then `workspaces`, then `invoke`.
3. **Vault route.** After `invoke` comes `/v1/vaults/$VAULT_ID`, so `v1` appears twice in the full URL. Neither occurrence is a typo.
4. **Variables.** Print `ANTHROPIC_GOOGLE_CLOUD_PROJECT`, `ANTHROPIC_GOOGLE_CLOUD_WORKSPACE_ID` and `VAULT_ID` to see that each holds a value, since all three are substituted into the path.
5. **Token.** The bearer token is the output of `gcloud auth application-default print-access-token`. Run that command alone to see that it prints one. A line copied from a direct-API script would send `$ANTHROPIC_API_KEY` instead.
6. **Companion headers.** The `Authorization` header is sent alongside `anthropic-version: 2026-10-21` and `anthropic-beta: managed-agents-2026-04-01`. Check both values character by character.